**Troubleshooting: unexpected identity values in Claude Code telemetry behind a Claude apps gateway**

These entries apply to Claude Code's OpenTelemetry export when developers use a Claude apps gateway.

**Symptom: a custom `user.*` key is ignored, but `department` arrives.**
Keys that you set in `OTEL_RESOURCE_ATTRIBUTES`, such as `department` or `team.id`, are attached to metrics and events under `OTEL_METRICS_INCLUDE_RESOURCE_ATTRIBUTES`, which is true by default. On sessions signed in to the gateway through `/login`, the gateway identity is applied last, so `user.*` and `identity.*` keys from that variable are ignored. Expect the identity provider's subject in `user.id`, the signed-in address in `user.email`, comma-separated groups in `user.groups`, and `identity.source: gateway-oidc`.

**Symptom: some startup events show an unfamiliar `user.id` and no `identity.source`.**
Claude Code opened the session while signed out of the gateway, which can happen after the gateway ends the sign-in. Events logged before the developer signs in, including `managed_settings_resolved`, `plugin_loaded` and `mcp_server_connection`, lack the gateway identity and carry the anonymous `user.id`. That value is random, generated on first run and stored in `~/.claude.json`. It isn't derived from the Claude account and contains nothing personal. No setting changes it, and removing the file gives an unrelated new value on the next run.

**Symptom: gateway sessions report `anthropic.provider` as `firstParty`.**
This attribute, available from v2.1.317, has values such as `firstParty` for the Anthropic API, `bedrock`, `vertex`, `foundry` and `gateway`. Sessions on a Claude apps gateway, or on another gateway at `ANTHROPIC_BASE_URL`, can report `firstParty` too. Check `anthropic.custom_base_url` to separate them from Anthropic API sessions. It is `true` when a Claude apps gateway, `ANTHROPIC_BASE_URL` or a provider's base URL variable routes requests somewhere other than the provider's own service, and `false` otherwise.